# Help-desk briefing: what changed on screen after the Claude Desktop update

This briefing is for support staff at organizations that run Claude Desktop as a third-party (3P) inference deployment. It covers v1.49585.0 (2026-09-08) and v1.52386.0 (2026-09-10).

**"The app opened in Chat this morning."** This is expected. v1.52386.0 changed launch to show the home composer in the last-used mode, Chat or Cowork. Cowork no longer always came first.

**"A hook from our plugin ran in Chat."** The same release extended hooks from organization plugins to Chat, matching Cowork.

**"The model picker shows text about each model."** Where the deployment discovers its models from a gateway, v1.49585.0 began displaying the description that the gateway provides for each one.

**"Tool search is on, and nobody set `toolSearchEnabled`."** Check the provider and the base URL. v1.49585.0 ended the suppression of Claude Code's experimental features in some deployments only:

| Deployment | Result in v1.49585.0 |
|---|---|
| Claude API, Amazon Bedrock, or Bedrock Mantle, no custom base URL | Tool search on by default |
| Google Vertex AI, no custom base URL | On by default with Claude 4.5 and newer models |
| Any of those providers behind a custom base URL | Unchanged |
| Gateway or Foundry | Unchanged |

**"The Setup window shows a notice under a setting."** Pass it to the administrator. v1.52386.0 added deprecation notices beneath managed-configuration settings that are due to stop being accepted, and each one names the date and the replacement to use.